**Q: What does sticky routing actually do for my bill?**

It spares you from paying for an attempt that's likely to be declined. In server-side fallback, the Claude API beta (header `server-side-fallback-2026-07-01`) that retries a refused request on another model, sticky routing skips the first model on later turns of a conversation. The condition is that you keep `fallbacks` in those later requests.

An attempt that sticky routing skips is not billed. Compare that with letting the first model try again: a decline partway through its output is billed, and a decline before any output is billed in the billed categories. One caveat for your accounting is that a turn served by sticky routing gets no fallback credit.